# How to declare a Managed Agents agent on Amazon Bedrock with Terraform

The Anthropic Terraform provider, installed from the source address `anthropics/anthropic` and in public beta, includes a resource called `anthropic_beta_bedrock_agent`. It manages a Claude Managed Agents `agent` on Amazon Bedrock.

**1. Set the three required arguments.** `name` is a human-readable label. `model` takes an Amazon Bedrock inference profile ID, whose prefix (`us.`, `eu.` or `global.`, for example) decides where the model runs. `execution_identity` names an IAM role in your account that a session of the agent can take when its create-session request names no role. A create-agent request with no role, or with an empty one, gets a 400 error from Amazon Bedrock.

**2. Describe the agent.** The optional `system` argument holds the system prompt, and `description` says what the agent does. `metadata` stores arbitrary key-value pairs: 16 at most, with keys up to 64 characters and values up to 512.

**3. Add skills and orchestration if needed.** `skills` lists up to 20 folders of skills. `multiagent` configures multiagent orchestration, and Amazon Bedrock supports only its `coordinator` type, so any other type fails with a 400 error.

```terraform
resource "anthropic_beta_bedrock_agent" "example_beta_bedrock_agent" {
  execution_identity = {
    aws_role = { role_arn = "arn:aws:iam::111122223333:role/ExampleAgentRole" }
  }
  model       = { id = "us.anthropic.claude-sonnet-5-5" }
  name        = "My First Agent"
  description = "A general-purpose starter agent."
  metadata    = { foo = "bar" }
  multiagent  = { coordinator = { agents = [{ self = {} }] } }
  skills      = [{ sandbox_path = { path = "/workspace/skills" } }]
}
```

Because the provider is beta pre-release software, Anthropic warns that breaking changes may require updates to a configuration like this one.